**I have our Slack workspace ID, the one starting with T. That goes in `id` on Anthropic's `anthropic_beta_claude_tag_slack_workspace` Terraform data source, right?**

No, those are two different identifiers. The `id` argument is the workspace's identifier that starts with `slws_`. Slack's own identifier for a workspace starts with `T` and is the value found in `slack.workspace_id`. To look a workspace up by that value, use `find_one_by.slack_workspace_id`:

```hcl
data "anthropic_beta_claude_tag_slack_workspace" "example" {
  find_one_by = {
    slack_workspace_id = "T0123ABCD"
  }
}
```

This argument takes Slack's identifier for one workspace, not the `slws_` value. With it, `data` holds that workspace alone, or nothing when the workspace is not set up.